**Where the intake assessment is consolidated**

Once a prior authorization request has been assessed, the Prior Authorization Review skill (anthropics/healthcare) gathers the results into a single JSON file. That file carries a `request_id`, a `created` value in ISO datetime form and a `status` of "assessment_complete". Its content is divided five ways: `request` (member, service, provider), `clinical`, `policy`, `criteria_evaluation` and `recommendation`. Step 8 of the Intake & Assessment subskill, titled Create Assessment Waypoint, writes it to the path `waypoints/assessment.json`.